**Working with freee data through conversation with Claude**

Someone who wants to draft, register and analyze data across freee products by talking to Claude can do so with a plugin from the Claude marketplace. The plugin links freee's product suite to Claude, so that these three kinds of work are requested in natural conversation. Its name in the marketplace is simply freee, and its page sits at claude.com/marketplace/plugins/freee-connector.